**I have loads of skills installed in Claude Code, and one with a well-written description just doesn't trigger on plain requests. Can the number of skills affect that?**

Yes, it can. The listing of skills has a character budget, and when many skills are installed, Claude Code shortens their descriptions so everything fits. The trimmed text may be missing the very keywords Claude needs to connect a request to your skill, even though the full description contains them.

Truncation is the third cause to check when a plugin skill runs from its `/<plugin>:<skill>` command but is never invoked unprompted. Before blaming it, confirm the skill doesn't set `disable-model-invocation: true` and that its description reflects how people ask.